When a third-party service receives an opaque placeholder string from a Claude Managed Agents session instead of the real key, one cause is that the placeholder sat in a request part where substitution is switched off. The platform leaves such text as it is: the vaulted secret is not swapped in, and the placeholder is not deleted. Whether the header or the body is switched off depends on the `injection_location` booleans of the environment-variable vault credential.